**Custom tools (Claude Agent SDK for Python)**

A custom tool is a Python function that an application offers to Claude, which Claude invokes as needed. The SDK implements custom tools as in-process SDK MCP servers. Such a server runs directly within the Python application, so it does not need the separate process that a regular MCP server requires. Custom tools are enabled by `ClaudeSDKClient`, the SDK's class for interactive conversations with Claude Code.